General counsel at a logistics firm is engaging a data consultant who will work on his own laptop and build on tools he wrote years ago. The draft transfers only what is made "using Company equipment" and excludes "Consultant's existing materials" without listing them. She wonders how much is left.

Both points are covered by the `ip-clause-review` skill in Anthropic's claude-for-legal `ip-legal` plugin. On scope, it has Claude check whether the assignment covers all IP created in the course of the engagement, only IP related to the company's business, or only IP created using company resources. Narrow scope counts as a gap if the work product is expected to range broadly. On the pre-existing IP carveout, it asks what the counterparty excludes from the assignment and whether that list is specific or open-ended.

A weakness on either point goes to the top of the memo with a proposed redline.